Onboarding notes for a solar-installation quoting tool have a blank under "who can enable activity reporting, and where?" The tool calls Claude through Claude Platform on AWS, and a new engineer has been asked to fill it in so the team can see when Anthropic staff view its data.

Those Access Transparency records are readable only while the Compliance API is on. It is enabled in the Claude Console with the **Compliance API** toggle on the Compliance page, at platform.claude.com/data-controls/compliance.

Whoever flips the toggle does so as an IAM principal, and that principal needs the `aws-external-anthropic:UpdateComplianceSettings` action on `Resource: "*"`. The `AnthropicFullAccess` policy includes this action, so a principal with that policy already has it. Reading the Activity Feed afterward calls for a separate action, `aws-external-anthropic:ListComplianceActivities`.